**Text of the stand-in progress update by `display` value**

The stand-in progress update is a `thinking` block that can end a Claude API response that stopped early near a tool call, on supported models such as `claude-opus-5-6` (beta). Its text depends on the thinking `display` value:

- With `"updates"` or `"summarized"`, it is exactly `This part of the response was interrupted before it finished.`
- With `"titles"`, it is the same text followed by a newline.
- With `"omitted"`, it is empty.